**I'm adding shutdown handling to my Zoom RTMS backend. Once I send the close request, I get a reply before things actually shut down, right?**

Yes. According to the RTMS connection reference in the Zoom plugin from Anthropic's knowledge-work-plugins repository, a backend that sends `STREAM_CLOSE_REQ` on the signaling socket should expect two things in order. First comes a `STREAM_CLOSE_RESP` message, and after that the normal connection shutdown and cleanup. `STREAM_CLOSE_REQ` is the message a backend uses to ask RTMS for a clean end to a stream, and `STREAM_CLOSE_RESP` is the response to it.